**Asked by a veteran of many paginated APIs:** "Page too large" always means halve the page size and go again. I plan to do that for `transcript_page_read_limit_exceeded` on the Claude Compliance API. Any objection?

**Answer:** Yes. Lowering `limit` is not a reliable way around this 400, which `GET /v1/compliance/apps/sessions/local/{session_id}/messages` can return for a page of a very large local session (one that runs on a user's machine). Do not resend the failed request, whichever sort order it used.

What you change is the direction. If the failure came with `order=desc` (newest first), restart that session oldest first, with no `page` and either no `order` or `order=asc`. If the request was already oldest first, stop reading that session, record it as incomplete, and contact your Anthropic representative with the `request-id` response header.